**New job, new Linux workstation, and everything here goes out through a company proxy. How do I get the Claude Code installer to use it? I don't even know the proxy's address.**

Set two environment variables, `HTTP_PROXY` and `HTTPS_PROXY`, to the proxy's address before you start the installer. Your IT team can give you the proxy URL, or you can look for it in your browser's proxy settings.

On macOS or Linux, export both variables and then run the Claude Code install command:

```bash
export HTTP_PROXY=http://proxy.example.com:8080
export HTTPS_PROXY=http://proxy.example.com:8080
curl -fsSL https://claude.ai/install.sh | bash
```

Replace `http://proxy.example.com:8080` with your company's real proxy address. Keep the order shown: both variables come first, so that the installer runs through your proxy.